Acceptance of an MCP authorization proposal or extension rests with Maintainers and Core Maintainers, and finding a sponsor for a SEP, a proposal in the Model Context Protocol's SEP process, is governed by the SEP guidelines. An author who presents a draft can receive feedback and a signal of support, but not acceptance, from the MCP Authorization Interest Group.